A meal-delivery company's ordering agent, built on Claude, has a test command that runs cleanly and prints a score. The lead developer takes that as a green light and wants to start an overnight series of prompt changes.

Running without errors makes an eval runnable, which is not yet the same as trustworthy. The `/claude-api hillclimb` flow, which improves an app through repeated rounds against a fixed eval, requires the harness (the code that runs and grades cases) to be proven sound before round 1. Climbing on a broken measurement is worse than not climbing, because the team "improves" an artifact, declares victory and ships nothing.

The required checks include confirming that the eval can detect the improvement sought, probing that mechanisms such as the agent's tools are really wired in, recomputing the headline number from raw per-case results, and spot-checking the grading on baseline failures.